An instructor preparing a workshop on the Model Context Protocol (MCP) needs the smallest complete tool definition to show beginners, ideally one where the caller supplies nothing at all. SEP-1613, the proposal created on 2025-10-06 that set JSON Schema 2020-12 as MCP's default schema version, includes a suitable example, a clock tool:

```json
{
  "name": "get_current_time",
  "description": "Returns the current server time",
  "inputSchema": {
    "type": "object",
    "additionalProperties": false
  }
}
```

She can point out that `inputSchema` is still present even though the tool has no parameters, and that this schema accepts only the empty object `{}`. It has no `$schema` field, so it is read as 2020-12. She also tells students that SEP-1613 records the design as accepted and that the current MCP specification is authoritative.